A business that wants Claude to work with its existing APIs, but does not want to write a connector for each one, can use a plugin that builds the tools for it. That plugin is AnythingMCP, found in the Claude marketplace. More than 180 connectors come ready-made (the listing's figure is "180+") and take one click apiece to add. For an API outside that set, the listing says any REST, SOAP, GraphQL or SQL API can be converted into MCP tools, the kind of tools Claude can use.